# A Zoom Video SDK Session on Windows, Stage by Stage

The Zoom plugin in anthropics/knowledge-work-plugins, a partner-built plugin, describes the Zoom Video SDK for Windows as a hierarchy of objects five levels deep. Its guide says when each level is used, and those uses can be read in order.

**After SDK init (Level 1).** This level controls your own streams, for example with `sdk->getVideoHelper()->startVideo()`. Other helpers also hang from the root `sdk` object. Audio devices are checked with `sdk->GetAudioDeviceTestHelper()->startMicTest()` for the microphone and `sdk->GetAudioDeviceTestHelper()->startSpeakerTest()` for the speaker.

**After session join (Level 2).** Session info is fetched here. `sdk->getSessionInfo()->getMyself()` returns the local user.

**Getting user objects (Level 3).** `session->getRemoteUsers()`, or in full `sdk->getSessionInfo()->getRemoteUsers()`, returns the other participants. A user object can be passed to the user helper: `sdk->getUserHelper()->removeUser(user)` kicks that person, and `sdk->getUserHelper()->makeHost(user)` makes them host.

**Subscribing to video or share (Level 4).** The example is `user->GetVideoCanvas()->subscribeWithView()`. This is the Canvas API: `GetVideoCanvas()` on an `IZoomVideoSDKUser` yields an `IZoomVideoSDKCanvas`, and `subscribeWithView(HWND, aspect, resolution)` has the SDK render straight to your window. The guide recommends it for standard video conferencing UI and credits it with best quality, no CPU overhead and automatic scaling.

**Receiving raw frames (Level 5).** The call is `pipe->subscribe(res, myDelegate)`.

Three further features are reached from the root object through their own helpers or controller:

```cpp
sdk->getSubSessionHelper()->joinSubSession(id);
sdk->getBroadcastStreamingController()->startBroadcast();
sdk->getLiveTranscriptionHelper()->startLiveTranscription();
```

They join a subsession, start a broadcast and start live transcription, in that order.